**Which productivity numbers does the Claude Code Analytics API give me? Is the commit count all of a developer's commits?**

Look in the `core_metrics` object of each Claude Code Analytics API record:

```json
"core_metrics": {
  "num_sessions": 5,
  "lines_of_code": {
    "added": 1543,
    "removed": 892
  },
  "commits_by_claude_code": 12,
  "pull_requests_by_claude_code": 2
}
```

`num_sessions` counts the distinct Claude Code sessions that the actor (the user or API key) started. `lines_of_code.added` and `lines_of_code.removed` total the lines Claude Code added and removed, summed over every file.

The commit figure is narrower than a developer's whole git history. `commits_by_claude_code` counts git commits made with Claude Code's commit functionality, and `pull_requests_by_claude_code` counts pull requests opened with its PR functionality.